Computer use in Claude Cowork lets Claude work with the apps and files on the user's machine. Claude can pull together a competitive analysis from local files and connected tools, then compile it into a formatted report. It can open a phone simulator, interact with an app the user developed, and find UX issues. It can also navigate apps that have no connector, like an internal dashboard or a specialized tool a team uses. The feature is in beta for Pro, Max, and Ultra plans in Claude Desktop on macOS and Windows.